A theater ticketing service rewrites show blurbs with Claude in bulk. The marketing lead wants to glance at progress in a browser, while the backend developer wants the same information inside a script.

The Message Batches API serves both. For a person, the Console page at https://platform.claude.com/workspaces/default/messages/batches shows the state of a batch. For code, the retrieval endpoint `messages/batches/retrieve` returns the batch object. Two parts of that object matter here: `processing_status`, the stage the batch is in, and `request_counts`, which tallies the requests still processing and the requests with each result type (`succeeded`, `errored`, `canceled`, `expired`). In the Python SDK:

```python
import anthropic

client = anthropic.Anthropic()
batch = client.messages.batches.retrieve("msgbatch_01HkcTjaV5uDC8jWR4ZsDV8d")
print(batch.processing_status)
print(batch.request_counts)
```

The argument is the batch's `id`, given when the batch was created.